**Q: Our team wants Claude to tidy up SharePoint folders and also update rows in a SharePoint list. Does one permission do both?**

It takes two. In the Claude for Government Microsoft 365 connector, `Files.ReadWrite.All` lets Claude create, replace, rename, move, copy, and delete files and folders that the member can edit in OneDrive and SharePoint. It also covers creating sharing links for people in your Microsoft tenant and publishing pages on SharePoint sites. List items fall under `Sites.ReadWrite.All`, which lets Claude add, edit, and delete them.

Sharing links, page publishing, and list editing also need the matching **Optional tools** choice on the **Microsoft 365** card: **Sharing links** or **SharePoint lists and page publishing**. Both are off by default and need Claude Desktop 19.9903.0 or later.